A film-subtitling company uses Claude in three places: Claude Platform, Claude Platform on AWS, and Claude Models on Google Cloud (Anthropic managed). An engineer writing one setup checklist for all three wants to mark each storage step as mandatory or not.

For Enterprise Frontier Safeguards (EFS, in beta), the Safety data bucket is mandatory in all three. It's the bucket in the company's own cloud account that holds Sealed Safety Data, the encrypted prompts, responses, and model reasoning. A workspace that stops using customer-owned storage leaves EFS.

The Case bucket, which receives readable Transcripts and Safety Cases, is also required on Claude Platform on AWS and on Claude Models on Google Cloud (Anthropic managed). The engineer marks it mandatory for those two.

That requirement doesn't double the bucket count. One bucket can be both the Safety data bucket and the Case bucket, so the checklist selects the same bucket for each role.